**I'm rendering a chat view for a long Claude Managed Agents session. Which event holds the reply, and what is this "compacted" event that appeared partway through?**

Render `agent.message`. In Claude Managed Agents (beta), that event carries the agent's response content blocks.

The other event is `agent.thread_context_compacted`. It tells you that the conversation history was compacted to fit the context window.

You may also see `agent.thinking` and be tempted to show it as a chat bubble. It has no reasoning to display: the event only signals that the agent is making forward progress through extended thinking, and it does not carry the thinking content. A "working" indicator is a fitting use for it.